`usage.prompt_tokens_details` and `usage.completion_tokens_details` are OpenAI response fields that stay empty whenever the reply comes from the Claude API's OpenAI SDK compatibility layer. That layer is Anthropic's means of testing Claude with an official OpenAI SDK, and it supplies no detailed token breakdown for either the prompt or the completion. The counts it does fill in are `usage.prompt_tokens`, `usage.completion_tokens` and `usage.total_tokens`, all fully supported.